A Claude API request that relied on default settings ran at `high` on Claude Sonnet 4.6, and after a move to Claude Sonnet 5.6 it runs at `medium`. Claude Opus 5.6 and Claude Haiku 5.5 also start from `medium`, whereas Claude Fable 5.2 starts from `high`. The setting whose default differs in this way is the effort parameter, the control that steers adaptive thinking.